The `SendFeedback` tool no longer exists, and the Claude Agent SDK for TypeScript stopped shipping the types that described it in version 0.3.347. A project that upgrades and finds two type names missing is seeing this removal. The names taken out by the release were `SendFeedbackInput` and `SendFeedbackOutput`.